**`send_message`: the Ruby name for sending a thread turn**

`send_message` is the method that sends one turn on the Ruby SDK's message thread helper; the Ruby helper does not use the name `send` for this. PHP's helper does call it `send`. Both helpers ship from PHP 1.2.0 and Ruby 2.2.0 onward and manage a message thread, the beta Claude Messages API feature that keeps a conversation server-side for a short time.

```ruby
thread = client.beta.messages.thread(...)
thread.send_message({...})
```

```php
$thread = $client->beta->messages->thread(...);
$thread->send([...]);
```